Three scenarios for one company, a bull case, a bear case and a base case, form the framework that one skill in the Daloopa plugin for Claude provides. That skill is named `bull-bear`. It belongs to a plugin whose Claude marketplace listing describes its contents as financial analysis skills powered by Daloopa's institutional-grade data.